**A drafted Skill that explains too much and keeps schemas inline**

Picture a freshly drafted data-analysis Skill that defines win rate and holds a full table schema in `SKILL.md`. The definition is unnecessary, since Claude already knows the term, so the developer asks for it to be cut. For the schema, the developer can say: "Organize this so the table schema is in a separate reference file. We might add more tables later." Both requests go to Claude A, the instance that wrote the draft. In Agent Skill development, these steps are called reviewing for conciseness and improving information architecture.